A procurement manager is filling in a feature checklist after his company signed up for the Claude Enterprise plan. He has been ticking every item that a plan comparison shows for Enterprise, on the assumption that all of them came with the contract. One item about data retention carries a footnote.

That item is Zero Data Retention for Claude Code. Among Claude subscription plans, it is available only on Enterprise, not on Pro, Max, Ultra, or Team. Even on Enterprise, it is not included in the standard plan. It requires separate enablement by Anthropic, and only qualified accounts can get it.

He should therefore leave Zero Data Retention unticked unless Anthropic has enabled it for the company's account. Buying the standard Enterprise plan alone does not put it in effect for Claude Code.